A two-person team runs a contract-review tool for small landlords, written in TypeScript, and their Claude API bill has doubled. Every question resends the same long lease, and nobody knows what a request will cost until the invoice arrives.

These are two separate problems, and the Claude API TypeScript SDK (`@anthropic-ai/sdk`) has a cost strategy for each. Prompt caching handles context that repeats across requests: adding `cache_control: { type: "ephemeral" }` to `client.messages.create` makes the cached portion cheaper on subsequent requests, while the first request is paid at full cost. Token counting handles the uncertainty: `client.messages.countTokens(...)` returns `input_tokens` before the real request is sent, and multiplying that count by the model's per-token input price gives an estimated input cost. For the lease tool, caching lowers the price of the repeated lease text, and counting shows the input cost of a new lease in advance.